The `/one-pager` command in the Investment Banking plugin of Anthropic's anthropics/financial-services repository gives Claude a research list for a company strip profile, a one-page summary slide. The list covers the company overview (HQ, founded, employees, leadership), the business description and positioning, key financials (revenue, EBITDA, margins, growth), valuation metrics (market cap, enterprise value or EV, multiples), and recent developments and news. Top shareholders are researched as well, for public companies.